`defer_loading` is an optional boolean on tool definitions in the Claude Messages API, including the custom `Tool` object. Setting it to true has two effects. The tool is not included in the initial system prompt, and it is loaded only when tool search returns it via `tool_reference`.

```json
"defer_loading": true
```